**Q: In the Zoom Windows Meeting SDK, I can get the number of active speakers from the active-audio callback's list length, correct?**

Yes, the Zoom plugin's example does exactly that. The callback is `onUserActiveAudioChange` on the audio listener interface `IMeetingAudioCtrlEvent`, and it receives an `IList<unsigned int>*` of active audio users. The example's `AudioEventListener` first checks the pointer and returns if it is null. It then calls `GetCount()` on the list and prints the result as the number of active speakers.

```cpp
void AudioEventListener::onUserActiveAudioChange(IList<unsigned int>* plstActiveAudioUser) {
    if (!plstActiveAudioUser) return;

    int count = plstActiveAudioUser->GetCount();
    std::cout << "[AUDIO] Active speakers: " << count << std::endl;
}
```